**Does Rocket Money expect people to end up with one all-purpose AI agent handling their whole life?**

No, it expects the opposite. Aaron Dignan, Rocket Money's VP of Product & AI, stated the company's view in Anthropic's case study on Rowan, Rocket Money's Claude-based personal finance agent: "Our hypothesis is that people will eventually hire a handful of specialized agents for the major roles in their life, not one agent for everything." He presented this as a hypothesis about where things are heading, held by Rocket Money. In that picture a person would have several agents, each covering one major role, and Rowan is designed for the role that concerns money.